**Why a second GitLab token does nothing yet**

An admin who saves an additional GitLab token in Claude Tag may find that no workspace or channel is using it. This is expected: only the first token added from the **Claude's connectors** tab turns on everywhere at the moment of saving, and each one after it starts in the off state. To put the later token to use, the admin opens GitLab's page and chooses its places under **Assign access**.